**Is the Claude Platform telemetry destinations API just CRUD?**

*From experience I expect the usual create/list/update/delete for telemetry destinations. Anything beyond that?*

There is a fifth request: test. On Claude Platform, a telemetry destination is what you add to set up OpenTelemetry API tracing, and its API offers create, list, update, delete and test requests. The reference, which sits under a beta path, is at `https://platform.claude.com/docs/en/api/beta/organization/telemetry_destinations.md`. It covers requests for the destinations themselves and for their workspaces, along with every request field and the response fields. If you are wrapping this API in a client, plan for the test call and for the workspace requests as well as the four operations you expected.